**We run ten location pages that share one paragraph with the town name changed. Am I right that this gets flagged?**

Yes. That exact pattern is how the seo-ai-visibility audit checklist in Anthropic's Small Business plugin describes failing its duplicate content check: the same paragraph across ten location pages with the town swapped. It sits among several other technical checks. HTTPS should cover the whole site with no mixed content. The mobile layout should be readable and tappable at phone width. Main content should become visible in a couple of seconds on a normal connection. There should also be no broken links in the main navigation or on what the checklist calls money pages.